The request listed last in a Claude API message batch might be the first one whose result appears. Submission order is not preserved in the results, so a PHP program needs something other than a counter to pair outputs with inputs. Each result entry from the Claude PHP SDK carries the ID that its request was given at creation, and that value is read as `$entry->customID`.

```php
$byId = [];
foreach ($client->messages->batches->resultsStream($batch->id) as $entry) {
    $byId[$entry->customID] = $entry->result;
}
// $byId['req-1'] is the result of the request labeled 'req-1'
```